Multi-turn continuity in a Claude API conversation with extended thinking could be kept without receiving the thinking text, starting March 16, 2026. The response held on to its thinking blocks and their `signature`, and only the `thinking` field was left empty. Code that parses responses therefore still met thinking blocks, with nothing to show from them. The request setting that produced this shape was `thinking.display: "omitted"`.